`tenant_id` and `request_id` identify different things in an Inference hooks frame, the JSON body Anthropic posts to an AI security server (Claude Enterprise only). `tenant_id`, a string or null, stands for the organization that the request belongs to. `request_id`, a string, is assigned per frame for correlation and has the same value as the `webhook-id` header. Both are opaque.

```json
{
  "request_id": "req_abc123",
  "tenant_id": "11111111-1111-1111-1111-111111111111"
}
```